**Q: Path and parameters for Claude token usage reports?**

Use the Messages Usage API, part of the Usage & Cost Admin API. Its path is `usage_report/messages` under `https://api.anthropic.com/v1/organizations`, and it needs an Admin API key. Send a GET request with these query parameters:

- `starting_at` and `ending_at`: the time range, as UTC timestamps formatted `%Y-%m-%dT%H:%M:%SZ`.
- `bucket_width`: the size of each fixed interval of aggregated usage, for example `"1d"` for daily.
- `limit`: a number, such as `1` for a one-day test query.

A Python example covering yesterday:

```python
from datetime import datetime, time, timedelta

end_time = datetime.combine(datetime.utcnow(), time.min)
start_time = end_time - timedelta(days=1)
params = {
    "starting_at": start_time.strftime("%Y-%m-%dT%H:%M:%SZ"),
    "ending_at": end_time.strftime("%Y-%m-%dT%H:%M:%SZ"),
    "bucket_width": "1d",
    "limit": 1,
}
```